About two hours of imported footage is what 500 credits covers on Eddie, the service that builds edits from uploaded interview footage while Claude reads transcripts and checks shots. Those 500 credits are free and go to new accounts. Both numbers are the claim of the Claude marketplace listing for the Eddie AI plugin, which reads: "New accounts get 500 free credits, about two hours of imported footage."